A supplier quality specialist is preparing a controlled document that will go to a vendor. The draft comes from the Claude for Manufacturing plugin in Anthropic's `claude-plugins-official` repository, and he wonders whether the table of counts, filters and queries behind the numbers belongs in what he sends.

That table is the figures block, which the shared file `computed-figures.md` requires for every run that reports a number. The file says where it goes in two cases. Where a skill already emits "the structured data behind the report," the figures block is part of that data. Where the output is a controlled document going to a customer or supplier, the block stays on the internal side. In his case the vendor receives the controlled document, while the block remains inside the plant for him to check the numbers against.